**Q: I can already list the prompts on my MCP server from my Python client, which is great, but now I want to grab just one of them and fill in its blanks. What does that call look like?**

Pass the prompt's name and a dictionary of argument values to the session's `get_prompt` method, then return the `messages` field of what comes back:

```python
async def get_prompt(self, prompt_name, args: dict[str, str]):
    result = await self.session().get_prompt(prompt_name, args)
    return result.messages
```

`prompt_name` identifies the prompt on the Model Context Protocol (MCP) server, and `args` maps each argument name to a string value. Those arguments are injected into the server's prompt function. Note that the field you return is `result.messages`, whereas the method that lists prompts returns `result.prompts`.